# Design note: handling attachments in an agent on Claude Sonnet 5.5

**Context.** An agent on the Claude API receives issues that sometimes include a CSV export or an animated GIF. This note covers how each attachment reaches the model.

**Price basis.** Claude Sonnet 5.5 lists at $2 USD per million input tokens and $10 USD per million output tokens. Prompt caching, which stores a repeated prefix, costs $2.50 USD per million for a 5-minute write, $4 USD for a 1-hour write, and $0.10 USD for a read. Content placed in the context is counted in tokens at these rates.

**CSV files.** There are two routes: paste the rows into the context, or upload the file through the Files API and work on it with the `code_execution_20260120` tool. Anthropic compared them using 25 aggregate questions over a 1,862-row slice of a public liquor-sales CSV, with answers computed by pandas and graded by exact match. Given the rows in context, Claude Sonnet 5 got 6, 7, and 7 questions right across three runs, a mean of 26.7%. Thinking was disabled for the evaluation because the in-context route could not complete at the default. That comparison ran on Claude Sonnet 5 and Claude Opus 5, not Claude Sonnet 5.5, so the design is to start with the upload route for aggregate questions and test it on our own files.

**Animated GIFs.** The API uses the first frame of an animated GIF and no other. A GIF and a PNG of its first frame count as the same number of input tokens, so converting one to the other changes nothing in the token bill. Information that appears only in later frames is not used.